The question templates in `ask-caisey.md`, which the Claude for Financial Advisors plugin uses to query CAISey, CAIS's assistant, contain four placeholders. `{household}` is the subject of the question. `{since}` is the start of the read's window. `{fund}` is a fund's name as Claude was given it, with its share class where one was given. `{missing}` is the fields that the first answer did not state, written in plain words.